Jentic, the Claude marketplace listing that searches more than 10,000 APIs from inside Claude, provides three tools. Its page lists them by name:

- `search_apis`
- `load_execution_info`
- `execute`

These names appear under the "Tools" heading of the Jentic listing at claude.com/marketplace/plugins/jentic, in the order shown here.